Blind retries were the original design of a film archive's cataloging tool: any failed Claude API call went back into the queue unchanged. Three kinds of failure need a correction first.

- **404 `not_found_error`:** the requested resource was not found. Verify the endpoint path and any resource IDs in the URL.
- **409 `conflict_error`:** the request clashes with the resource's current state, for example after a concurrent modification or when a value that must be unique is already in use. Resolve the conflict, then retry.
- **413 `request_too_large`:** the request exceeds the maximum number of bytes for its endpoint.

On the first-party Claude API, the maximums are 128 MB for the Messages API and the Token Counting API, 256 MB for the Batch API, and 500 MB for the Files API. An oversized request has to shrink below its endpoint's limit.